**Test plan: four checks before production traffic reaches `claude-sonnet-5-6`**

This plan covers a Python service that moves from Claude Sonnet 5.5 to Claude Sonnet 5.6, which was released on December 21, 2026. It supplements the Claude Sonnet 5.6 migration checklist, which the team completes before switching.

**Check 1: requests that disable thinking.** Thinking is always on in Claude Sonnet 5.6. Find every path that turns it off, because that code was valid for Claude Sonnet 5.5 and can break on the new model.

**Check 2: requests with no effort level.** The default effort was `high` on Claude Sonnet 5.5 and is `medium` on Claude Sonnet 5.6. If the service relied on the old default, run the evaluation set at several levels and set the chosen level explicitly.

**Check 3: rewritten history.** List each place where the service edits a conversation's system prompt, its tools, or its earlier messages. Anthropic named these edits as a pattern that can break on Claude Sonnet 5.6, and also when moving from Claude Opus 5.5 to Claude Opus 5.6.

**Check 4: the new stop reason.** On models later than Claude 5.5, a response that uses structured outputs or strict tool calls can, in rare cases, stop with `schema_enforcement_failed`. The value means that the output didn't match the schema. Since it is rare, test the handler directly:

```python
def output_failed_schema(stop_reason: str) -> bool:
    return stop_reason == "schema_enforcement_failed"

assert output_failed_schema("schema_enforcement_failed")
```

The handler and an updated SDK both ship before the model changes.